A team lead at a logistics firm must make a vendor's native C++ library usable from the company's C# tools. Before anyone writes code, she wants rules for setting up the project and for releasing native memory.

The wrapper checklist in the Video SDK Windows guide of the partner-built Zoom plugin (Anthropic's knowledge-work-plugins repository) is meant for wrapping any native C++ library. Four of its items cover structure and lifetime:

- **Project:** a C++/CLI Class Library with `/clr` enabled.
- **Headers:** native includes in `.cpp` files only, with `void*` in the `.h` headers.
- **Lifecycle:** the destructor (`~`) plus finalizer (`!`) pattern.
- **Cleanup:** native objects deleted in reverse order of creation.

In the guide's lifecycle pattern, the destructor runs on `Dispose()` or at the end of a `using` statement, and the garbage collector calls the finalizer if `Dispose` was never called. The stated goal is to guarantee native resource cleanup.